**My `thenApply` callbacks query a database after each Claude response. What's the right setup for blocking callbacks in the Anthropic Java SDK?**

Pass your own executor with the `completionExecutor` builder method, which is available in the latest version of the SDK. The completion executor runs those callbacks along with the client's async request work, and the default one has up to 64 threads.

```java
import com.anthropic.client.AnthropicClientAsync;
import com.anthropic.client.okhttp.AnthropicOkHttpClientAsync;
import java.util.concurrent.Executors;

AnthropicClientAsync client = AnthropicOkHttpClientAsync.builder()
    .fromEnv()
    .completionExecutor(Executors.newVirtualThreadPerTaskExecutor())
    .build();
```

Virtual threads need Java 21 or later. On an earlier version, use `Executors.newCachedThreadPool()` as the argument. Closing the client shuts down an `ExecutorService` passed this way, so dedicate the executor to this client.